**Q: Surely history is just for display? My PHP reconnect code for Claude Managed Agents only handles approvals that arrive on the live stream.**

That misses a case. A tool event whose permission evaluated to `ask` is paused until you allow or deny it. If it happened before you reconnected, it sits in the listed history, and the new stream delivers only events that occur after it opens. Find any `ask` in the history with no confirmation and no result, and answer it like a live one:

```php
use Anthropic\Beta\Sessions\Events\ManagedAgentsUserToolConfirmationEventParams;

$client->beta->sessions->events->send(
    $session->id,
    events: [
        ManagedAgentsUserToolConfirmationEventParams::with(
            result: approve($event) ? 'allow' : 'deny',
            toolUseID: $event->id,
        ),
    ],
);
```

You write `approve()`: ask a person or apply your own rule, and deny when the run is unattended. This beta call, as written, needs PHP SDK 1.0.0 or later.